# Timeline of a Zoom Contact Center Session

The "Contact Center Architecture and Lifecycle" document in the partner-built Zoom plugin for Claude sets out a canonical lifecycle of seven steps for Zoom Contact Center integrations. It also states two contracts, one for events and one for context switching, and their rules bear on several of the steps.

**Step 1: Initialize context.** The integration begins by setting up its context.

**Step 2: Determine the active engagement context.** The context-switching contract makes `engagementId`, the identifier of an engagement, the primary state key.

**Step 3: Build or initialize the channel service or client.**

**Step 4: Register callbacks before launching the UI.** This ordering agrees with the event-driven contract, which says to subscribe early.

**Step 5: Start the channel view.** Callbacks are already registered when the view starts.

**Step 6: Process status and context events.** The event-driven contract says not to poll as a primary strategy. Handlers should be idempotent, meaning that handling the same event twice leaves the same result as handling it once, and events that arrive out of order or more than once must be handled safely. The context-switching contract adds two rules that matter at this stage. For messaging channels, the integration should never assume that only one engagement is in memory, and it should restore state every time the engagement context changes.

**Step 7: End and clean up.** The lifecycle closes here, with a condition on when state may be removed. Engagement state is cleared or archived only when end-state logic is complete, so that logic finishes first and the clearing or archiving follows it.